**All checks passed on my first plugin version, but it isn't in Anthropic's directory. Did something break?**

Probably not. Passing every check makes a version eligible, but it isn't live until it's published. For the first version, open the plugin's page in the developer portal at claude.ai/directory/manage and select **Publish**.

What happens next depends on the publish setting Anthropic applied, shown in the **Auto-publish** row of the **Overview** tab: the version may go live from your click, or a reviewer may publish it afterward. Publishing also requires a public GitHub repository. If yours is still private, the page shows **Publishing needs a public repository**; make it public, then select **Check for new commits**.